Gathering operational signals together, filtering out the noise and making action items clear are the three jobs of a triage workflow powered by Claude. Anthropic describes such a workflow as one that "aggregates operational signals, filtering out noise and elucidating action items." How to design it is one of the four learning topics of "Claude Code for Data Engineering", a webinar available on demand on claude.com.